A solo practitioner, Ingrid, finds a promising lease-review add-on for Claude on GitHub. It looks like a few text files, and she wonders why anyone would hesitate to install it.

The README of Anthropic's Claude for Legal repository explains the risk. It says that the community is building legal skills fast and that registries such as LegalOps Consulting's `lpm-skills` and Lawvable already list dozens. Nobody certifies those community skills, however. A lawyer who installs a random skill from GitHub is installing code that runs with access to their matter files, their practice profile and their research connectors. The practice profile is the plain-English `CLAUDE.md` file that describes a lawyer's playbook, escalation rules and house style.

That gap is the README's stated reason for the `legal-builder-hub` plugin, which adds a trust layer and requires a trust check before a community skill lands in Ingrid's environment.